**Half my team uses Cursor and the rest of us use Claude Code. Unblocked should work for both groups, correct?**

Correct. Unblocked, a plugin listed on the Claude marketplace that supplies organizational context to coding agents, works with Claude Code and with Cursor over MCP, the protocol that connects these agents to Unblocked's server. Its listing names five tools in total for the MCP route: Claude Code, Cursor, Windsurf, GitHub Copilot and Codex. There is also a second route that the listing gives as an alternative to MCP: Unblocked can be used through the Unblocked CLI, its command-line interface, and through the Unblocked API.